Relative paths have nothing to resolve against when a Claude Code plugin catalog is written inline in settings, because no repository stands behind it. For that reason, every plugin listed there needs an object type as its `source`. Besides `source`, an item can carry `name`, `description`, `version`, `strict`, `engines`, `headers`, and `headersHelper`. These items make up the `plugins` catalog of a marketplace source whose type is `settings`.